Someone renamed an argument in a marina app's slip-reservation function and forgot the JSON Schema kept in another file. For a week, the description sent to Claude no longer matched the Python code it described.

The `@beta_tool` decorator in the Claude Python SDK removes that second copy. It turns an ordinary function into a runnable tool and derives the input schema, the description of the arguments Claude should pass, from the function's signature.

```python
import json
from anthropic import beta_tool

@beta_tool
def reserve_slip(boat: str, date: str, extras: list[str] | None = None) -> str:
    """Reserve a slip for a boat.

    Args:
        boat: Boat name.
        date: Date in YYYY-MM-DD format.
        extras: Optional add-ons such as shore power.
    """
    return json.dumps({"status": "reserved", "boat": boat})
```

The decorated function goes to the beta tool runner, which drives the call-and-respond loop, through `client.beta.messages.tool_runner()` with `tools=[reserve_slip]`. The schema now lives next to the implementation instead of in a separate file.